**Q: I wrote a Claude Code plugin that hooks `tool.judge`. On a machine running sec-default, can my hook loosen the verdict?**

Generally no. sec-default is a mod (a plugin whose behaviour lives in a hooks module) built into Claude Code as the security default for organizations. Plugins that a person installs sit in the user tier, beneath the organization's prepend tier and above its append tier. At the `tool.judge` event, sec-default lets a user-tier plugin only tighten the verdict. There is one exception, which is the plugin's allow of a call that it made itself. For any call your plugin did not make, your hook can make the verdict stricter but not more permissive.